**Which parts of the board-minutes output get the work-product header, and where does its wording come from?**

Three parts get it: the drafting notes, the placeholder flags and the review checklist. The board-minutes skill in Anthropic's corporate-legal plugin (repository anthropics/claude-for-legal) classes these as work product and tells Claude to prepend the header to them. The wording is read from the `## Outputs` section of the plugin's config file, `~/.claude/plugins/config/claude-for-legal/corporate-legal/CLAUDE.md`. It differs by user role, and the role is recorded under `## Who's using this` in the same file. The skill marks the spot with this line:

```
[WORK-PRODUCT HEADER — per plugin config ## Outputs — differs by role; see `## Who's using this`]
```